**Making a custom worker show up in `workers_polling`**

You wrote your own worker for a self-hosted sandbox in Claude Managed Agents (beta) on Claude Models on Google Cloud (Anthropic managed), and you check `workers_polling`, the environment stat used to verify that a worker is connected. A worker is counted there only if it identifies itself when polling. Assign it an ID unique among your workers and repeat that unchanged ID on each poll for work, in the `Anthropic-Worker-ID` header.